**Async tools on a self-hosted server**

Async tools are called directly on a self-hosted Claude Managed Agents server: an agent that has them makes each call itself instead of writing a script. Two inference setups are exceptions to using them at all. If the server works with a model gateway, or with Amazon Bedrock in AWS GovCloud, create sessions without async tools.